Clones began failing on Fatima's runners the morning after a colleague swapped the base image. The company CA file was still in place, so she didn't know whether to blame the file, the image or the proxy.

The runner's log is the place to look. In a Claude Code self-hosted environment, a public beta on Team and Enterprise plans, a runner at v2.1.283 or later with `GIT_SSL_CAINFO` set builds a per-session certificate file for Anthropic-managed git, the mode that routes git through Anthropic. When it can't build that file, it logs a `[runner:warn]` line containing `did not build the certificate file` and the reason. Git then uses the `GIT_SSL_CAINFO` file as it is for Anthropic-managed git.

Fatima searches the log for that phrase and fixes what the line names. The build needs a system CA bundle and a readable file of PEM `CERTIFICATE` blocks, at most 1 MiB.